Where can an agent session look at a chart or a form? Four platforms list that capability, each for every Claude model: Amazon Bedrock, Claude Models on Google Cloud (Anthropic managed), Claude Platform on AWS, and the Claude API itself. The Amazon Bedrock route is limited to base64-encoded images, while the other three entries come with no such note. The capability in question is vision (image input) in Claude Managed Agents.